**Decisions reserved for people in `modernize-verify`**

The `/code-modernization:modernize-verify` command, part of the Code Modernization plugin for Claude Code, has a script compute whether each modernized module is PROVEN, PARTLY PROVEN or NOT PROVEN against the legacy code. Claude runs the checks and reports the results, but the command keeps three decisions out of its hands when it names what comes next.

The first concerns intended differences. Sometimes the new code behaves differently from the old on purpose, and the notes say so. A person must record that approval, and Claude never does. There are three places to put it. One is an `approvedInputs` entry at the top of `fresh-cases.json`, the file listing outputs from inputs that development did not use; it is written once per input and maps the input id to a reason:

```json
"approvedInputs": {"F23": "why"}
```

The second place is an `approvedDifference` field inside a single case, and the third is the table in `BASELINE.md`.

The second decision concerns the tests themselves. Test files that were removed or changed go to a person for review, and Claude is told never to undo those changes.

The third is sign-off. The command describes a PROVEN verdict this way: "it is evidence, not approval." A named person signs `analysis/$system/VERIFICATION.md`, where `$system` is the name of the system being modernized. After the signature, work moves on to the next module in the brief or to `/code-modernization:modernize-harden $system`.